Refusal of MCP responses over 8 MiB is all or nothing in self-hosted Claude Managed Agents. The server does not trim an oversized reply from a Model Context Protocol (MCP) server, a provider of agent tools, to make it fit. It rejects the reply, and an error takes the place of the tool's result for the model. Shortening is a separate behavior that applies to long results within the limit.